**`CreateTaskResult` on modern MCP connections**

`CreateTaskResult` is what `tools/call` returns on a modern-era MCP connection (revision 2026-07-28) when the server chooses to handle the call as a task. It carries `resultType: "task"`, which you can see in the MCP Inspector's Protocol and Network tabs. The choice belongs to the server and is made per request. Since task creation is server-directed, the Inspector offers no **Run as task** control on a modern connection.